An admin for a manufacturer's internal maintenance chatbot, built on Claude, tried to remove a retired Amazon S3 bucket from the organization's list. Several minutes later the row is still there.

With customer-owned storage for Enterprise Frontier Safeguards (EFS, in beta) on Claude Platform, the delete can need a second action. In the Claude Console, the row is under **Storage destinations** on the Data retention page, and its menu has **Delete**. If the row remains after a few minutes, she selects **Finish deleting** in that menu. After an hour, she contacts the Anthropic account team. The delete can't be undone.

The Admin API also needs more than one call for a draining bucket, one that workspaces have stopped using. With the Python SDK, the request is:

```python
client = anthropic.Anthropic()

deleted = client.beta.organization.external_storage.delete(
    "estrg_01SDCCSbTxrXDpWc1phhtcfK"
)
```

The first call returns a 400 error with `external_storage_in_use`. If the External Storage's `status.removal_started` is `true`, resend every few minutes.